**After upgrading `claude-agent-sdk`, my subagents started waiting on the agents they spawn. I thought those ran in the background by default?**

That was true in older versions. Before Python Agent SDK v0.2.169, an agent started by one of your subagents ran in the background by default, just like one started by the main agent. Release v0.2.169 was the first to bundle Claude Code v2.1.302 or later.

From that release on, when Claude omits `run_in_background` from an `Agent` tool call made inside a subagent, the calling subagent waits for the new agent, unless the new agent's definition sets `background` to `True`. Calls from your main agent still launch the new agent in the background by default.